The research step of Anthropic's clinical-trial-protocol skill (healthcare plugin, anthropics/healthcare on GitHub) has Claude synthesize its findings into five categories. Study design covers the most common design, comparators, blinding and phases. Endpoints covers primary and secondary endpoints, measurement methods and timing. Sample size gives the range by phase or study type along with powering considerations. Duration spans the treatment period, follow-up and total duration. Population describes common inclusion and exclusion criteria, age ranges and disease severity.